Getting the closed version of a Safety Case in Enterprise Frontier Safeguards (beta) depends on Anthropic finding a valid file in your Case bucket; without one, no closed file is written. The reason is that Anthropic applies its updates, closure among them, to the existing file where it sits. This leads to three restrictions on the Safety Case file in `review-cases/`: it stays where Anthropic put it, its contents stay unedited, and it is not deleted as long as `status.type` reads `open`.